The PHI record is Anthropic's record that your organization doesn't process protected health information (PHI). Access to the Enterprise Frontier Safeguards (EFS) beta on Claude Platform on AWS arrives only when this record exists and the terms are accepted. The record rules out HIPAA readiness for the organization. Follow the prompts if the Verification Portal asks about PHI; otherwise ask your Anthropic account team to add the record. A company with both a Business Associate Agreement and Legacy Zero Data Retention should not make this confirmation for its current organization, and should use EFS in a new one.